A developer writing a static-site link checker handles only the first tool request in each Claude reply, crashes on unrecognized tool names, and loops with `while True`.

The main loop of the Claude API orchestration-mode example (Python SDK, `claude-opus-5-6`) addresses all three problems. It walks every `tool_use` block, meaning each tool call in the response, and builds one answer per block:

```python
tool_results.append(
    {
        "type": "tool_result",
        "tool_use_id": block.id,
        "content": output,
        "is_error": is_error,
    }
)
```

After the last block, all results go back together in one user message:

```python
self.messages.append({"role": "user", "content": tool_results})
```

`tool_use_id` ties each answer to its call. An unrecognized name yields `f"unknown tool: {block.name}"` with `is_error` true. The loop is `for _ in range(MAX_MAIN_TURNS)`, an application constant capping iterations per user turn. When the cap is exhausted, it returns "(hit the main loop turn limit before finishing)".